An engineer maintaining a lab's reporting scripts wants his hand-written plots to match the ones his colleagues generate through Anthropic's Data Analyst plugin. He needs the exact style, size and font settings.

They are in the code template of the plugin's create-viz skill:

```python
import matplotlib.pyplot as plt
import seaborn as sns
import pandas as pd

plt.style.use('seaborn-v0_8-whitegrid')
sns.set_palette("husl")

fig, ax = plt.subplots(figsize=(10, 6))

ax.set_title('Clear, Descriptive Title', fontsize=14, fontweight='bold')
ax.set_xlabel('X-Axis Label', fontsize=11)
ax.set_ylabel('Y-Axis Label', fontsize=11)
```

The first two settings establish what the template calls a professional style: the `seaborn-v0_8-whitegrid` style and the `husl` palette. The figure is created with a `figsize` of 10 by 6. Chart-specific code goes after the figure is created. The template marks the last three lines as always included, giving every chart a bold 14-point title and 11-point labels on both axes.